**I assumed Isometric's AI agents replace the human verifiers entirely. Isn't that the point of calling it "agentic" certification?**

No, that isn't how Isometric presents it. In its Claude marketplace listing, Isometric calls itself the agentic certification platform for the industrial economy, and it says that its AI agents work alongside human verifiers. By Isometric's account, the agents review every data point, and the purpose of that review is that "expert judgment is freed for the calls that matter." People remain part of the process in that description: the agents cover the full set of data points, and the human experts can put their judgment toward the decisions that matter.